A multi-threaded web scraper whose result count changes from run to run is the first review task in the Claude Cookbook's Python notebook on memory and context management. The cause is a race condition, in which several threads modify shared lists without synchronization. The task is there to demonstrate Claude (Claude Sonnet 4.6 unless overridden) saving information to memory files for later use. This is Session 1 of Example 1 (Basic Memory Usage), and the buggy code is `memory_demo/sample_code/web_scraper_v1.py`.

```python
# Load example code with a race condition bug
with open("memory_demo/sample_code/web_scraper_v1.py", "r") as f:
    code_to_review = f.read()
```